**`connectors`, `plugins`, `skills` and `artifacts` under `client.organization.analytics`**

In the Anthropic TypeScript SDK, each of these four sub-resources has a `list` method that sends a GET request to the path of the same name under /v1/organizations/analytics. `connectors.list` returns `AnalyticsConnectorActivitiesPageCursor`, `plugins.list` returns `AnalyticsPluginActivitiesPageCursor`, `skills.list` returns `AnalyticsSkillActivitiesPageCursor`, and `artifacts.list` returns `AnalyticsArtifactActivitiesPageCursor`.

```ts
client.organization.analytics.connectors.list({ ...params }) // GET /v1/organizations/analytics/connectors
client.organization.analytics.plugins.list({ ...params })    // GET /v1/organizations/analytics/plugins
client.organization.analytics.skills.list({ ...params })     // GET /v1/organizations/analytics/skills
client.organization.analytics.artifacts.list({ ...params })  // GET /v1/organizations/analytics/artifacts
```